**"Dreaming" in Claude Managed Agents: what is it?**

Dreaming is a scheduled process that reviews your agent sessions and memory stores, extracts patterns, and curates memories so that agents improve over time. It refines memory between sessions by reading the persistent session logs, which lets an agent improve from recurring mistakes and from user preferences.

Claude Managed Agents includes Dreaming alongside a feature called Memory, and both make use of session durability. A session is one run of an agent, and its model calls, tool calls, and results are kept in a log outside the process running the agent. That lasting record is what Dreaming reads from.